**Q: I came across something called Cortellis Regulatory Intelligence while looking at things I can add to Claude. Who makes it, and is it an Anthropic product?**

Insira is the company credited with it. Cortellis Regulatory Intelligence is a connector listed in the Claude marketplace on claude.com, and its entry carries the tagline "Trusted Regulatory Answers, by Insira". A connector, in this sense, links Claude to an outside body of content, and this one links Claude to Insira's global regulatory content. The marketplace page has an "Add to Claude" button. The listing also refers to the connector as the Cortellis Regulatory MCP, so both names point to the same Insira offering.